An operations administrator is moving a team's Python scripts to a new build server. Each script has the Anthropic API key pasted into its code, and changing the key means editing a dozen files. Anthropic's SDK client accepts the key in two ways, according to the evaluation output in the Claude Cookbook's retrieval augmented generation guide (July 2, 2024).

The first way is to pass the key directly when creating the Anthropic client, which is what the scripts do now. The second is to set an environment variable named `ANTHROPIC_API_KEY`. For the build server, the administrator can set that variable in the environment where the scripts run and remove the pasted keys, leaving one value to update. Passing the key at client creation remains a valid option for any script that needs it.